The `url` field of a Claude connector's download target (experimental `io.modelcontextprotocol/files` extension) must be the address that responds with the file itself. Check that the user can read the file before you create it. If your API redirects to storage, have your server request the file without following the redirect, since following it can use up a single-use URL. Then give the storage address that the `Location` header names, which has to be on an approved host.